Setup verification for Enterprise Frontier Safeguards (EFS) comes ahead of any real requests for a platform's first customer on Claude Platform. A platform that holds the bucket verifies by sending test requests through the workspace with EFS on, each carrying the customer's user profile ID in the `anthropic-user-profile-id` header. Because Anthropic attributes those requests to the customer whose ID they carry, the test content needs to be harmless.